**Must a Bedrock request use the short profile ID?**

No. A Claude call on Amazon Bedrock usually carries a short inference profile ID like `us.anthropic.claude-sonnet-5-5`, which selects Claude Sonnet 5.5. A longer identifier is accepted in its place, one that adds the region and the account ID ahead of that same profile ID:

```text
arn:aws:bedrock:{region}:{account-id}:inference-profile/us.anthropic.claude-sonnet-5-5
```

Replace `{region}` and `{account-id}` with your own values. This longer form is the inference profile's full ARN.